**Q: One of the companies I follow reports next week, and I'd love not to stitch every step together by hand. Does anything in Claude's Earnings Reviewer plugin handle the whole sequence?**

The component named earnings-reviewer does. According to the plugin's Claude marketplace listing, it processes an earnings event end to end in three steps: it reads the call transcript and filings, it updates the coverage model (the financial model kept for a company you cover), and it drafts the post-earnings note. The listing says to use it when a covered name reports, meaning when a company in your coverage releases its results. For your case, that is next week, once the company has reported.